**Has the rival changed its story?**

Reps have started telling Anika, a competitive intelligence analyst, that their usual rebuttals against one vendor no longer land. The guide they rely on dates from the spring, and she suspects the vendor now pitches itself differently.

Claude can track how competitor positioning changes quarter over quarter, which helps a team anticipate the competitor's next moves and adjust strategy. Anika has it compare fresh intelligence with the older battlecard, the quick-reference sheet for selling against that competitor. Continuing her battlecard conversation with Claude, she writes:

```
Compare our current DataGuard intelligence to the battlecard from Q2. What has changed in their positioning, and should we update our counter-messaging?
```

DataGuard is the competitor here. The prompt asks for two things: an account of what shifted since the earlier quarter, and an assessment of whether the team's counter-messaging needs revising.